Present is the Claude Slides control that plays a deck full screen from inside Claude. A second option, Present with speaker notes, applies once the deck has notes, which are the presenter's text kept under each slide. It opens a second window that shows four things: your notes, a clock, the current slide and the next slide.